An organization with HIPAA readiness enabled has no access to one Claude API beta feature covered here: organization webhook endpoints. That exclusion also rules out regenerating such an endpoint's signing secret through the `regenerate_signing_secret` call. An organization without HIPAA readiness still depends on Anthropic switching the beta on for it, and its regeneration requests return `404` until then or whenever they omit `anthropic-beta: webhooks-2026-10-07`.